**Translating a Claude Code policy file into a macOS profile**

To enforce Claude Code policy on Macs through MDM, an administrator carries the top-level keys of `managed-settings.json` over unchanged and converts only the structure. Take this policy:

```json
{
  "permissions": {
    "deny": [
      "Read(./.env)",
      "Read(./secrets/**)"
    ]
  }
}
```

In a configuration profile, the nested `permissions` block turns into a dictionary and the two `deny` rules go into a plist array. The profile must place these values in the managed preferences domain `com.anthropic.claudecode`.